Can a PostgreSQL-backed, self-hosted Claude Managed Agents server start with no encryption key? Only if `store.allow_unencrypted_credentials` is changed from `false` to `true`, and it then saves credentials as plain text. A key remains necessary if the database ever had one, you use Docker Compose, you set `git.allowed_hostnames`, or you store OAuth credentials without a secret manager. The key is 32 random bytes encoded in base64, supplied by the Docker Compose and Kubernetes installs. It must arrive through the environment as `CMA_STORE__CREDENTIALS_ENCRYPTION_KEY`, never through the settings file.